An agent in Claude Managed Agents (beta) can get on with other work while a slow job runs on an MCP server, even when that job exceeds the time limit that normally applies to an MCP tool. The outcome is delivered to the calling script when the job is over. A call that the MCP server handles this way is called an MCP Task, and the session must have async tools for it to happen.